**When a turn compacts its history on a self-hosted Managed Agents server**

A turn on a self-hosted Claude Managed Agents server compacts its history when the context reaches roughly 90% of the model's context window, unless an operator picks another threshold. Custom thresholds are token counts assigned per model ID, and none can be lower than `50000`. Only models that support compaction can be given one. The thresholds are written in the server's YAML settings file, since no environment variable exists for them, under the key `compaction.triggers`.